According to the earnings-analysis skill in Anthropic's financial-services repository, earnings updates and initiation reports differ in how they handle company background and the XLS (spreadsheet) model. An earnings update mentions company background only briefly and treats the XLS model as optional. An initiation report spends 6-10 pages on company background and requires the XLS model.